**Why Claude needs a tool to create reminders on the Claude API**

Knowing when a reminder is due does not put that reminder into any system. In the Claude Academy reminder project, part of the "Building with the Claude API" course, Claude starts with no reminder capability at all, since nothing built in performs that action. The developer fills the gap by writing a custom tool, a capability Claude can call, that does the real work of registering the reminder. That tool is called "set a reminder."